**Q: I'm new to the Claude Compliance API. One project's details show `"is_private": false`. My reading is that everyone in the organization can see it. Do I have that correct?**

You do. In the project details that the Claude Compliance API returns, `is_private` set to false means the project is visible to all organization members. A value of true means the project is accessible only to its creator and to specified collaborators.

One fixed rule links this field to another. The boolean `is_coordinated` is true for projects whose conversations are remote sessions instead of chats, and whenever it is true, `is_private` is always true as well. A project showing `"is_private": false` is therefore one whose conversations are chats.